Ingrid builds developer tooling and has already written several Claude Code mods, which are plugins made of JavaScript or TypeScript event handlers called hooks. Her next one should extend the set of calls that hooks use by adding a named group of its own, and she wants to see that done in real code.

That set of calls is the mods API, the only way a hook can do anything outside its own code, such as draw, read a file, or make a network request. The built-in `telemetry` mod is a model for a mod that adds a namespace to the mods API. Its code is public in the anthropics/claude-code repository:

```
https://github.com/anthropics/claude-code/tree/main/mods/telemetry
```

The directory holds a complete plugin with its hooks module and tests. In Claude Code, this mod sends the analytics records that some mods log.